A genealogy society plans to convert 20,000 transcribed parish register entries into structured records in one batch. The developer's interactive code already catches compile-related failures and resends, and he's sketching a second script that would do the same for batched requests.

For those two failures, the Claude API handles retries itself. A structured outputs request with a JSON output schema is compiled before Claude runs, and it can hit a 429 `rate_limit_error` with the code `schema_compilation_rate_limit_exceeded` (the organization's share of compile time is used up) or a 529 `overloaded_error` (the API is busy compiling schemas). Inside a batch, the API keeps retrying such a request until the batch expires.

Retrying ends at expiry, so the import job should still check which entries came back with results. Using one schema for all the registers also avoids sending many different schemas.